A build engineer sees a migration agent report that it was refused permission to run the compiler, and he assumes something is misconfigured. In Anthropic's Claude Code Migration Kit, the refusal is intended. The file `templates/settings.json` denies the expensive commands inside loops: mutating version control, the compiler and long-running test commands. The kit's `CLAUDE.md` tells Claude that a denied command "is the design working: flag it, don't route around it."

One exception exists. A cheap typecheck such as `tsc` or `go vet` may be promoted into the loop, as Step 4 (compile) of the kit's README allows. That swap is made by editing `settings.json` at a gate, a point where the phase stops for human sign-off. It is never made by routing around a live deny. If the engineer wants a typecheck in the loop, the settings edit waits for a gate.